# Worked example: reading the response of Add Workspace To Service Account

A call to the Claude API endpoint `POST /v1/organizations/service_accounts/{service_account_id}/workspaces` adds a service account to a workspace. On HTTP 200 it returns a `ServiceAccountWorkspaceMember` object. This sample shows the shape only, and its values are placeholders:

```json
{
  "created_by_actor_id": "created_by_actor_id",
  "implicit": true,
  "service_account_id": "service_account_id",
  "type": "service_account_workspace_member",
  "workspace_id": "workspace_id",
  "workspace_role": "workspace_admin"
}
```

Start with `type`, which identifies the object as `"service_account_workspace_member"`. Next come the two sides of the membership. In real data `service_account_id` is a tagged ID of the form `svac_...`, and `workspace_id` has the form `wrkspc_...`. The `workspace_role` field gives the role that the service account has in that workspace.

Who set the membership up is answered by `created_by_actor_id`. It holds a tagged ID for the creating actor, either `user_...` or `svac_...`. The field is a string or null, so a parser must handle a null value.

The `implicit` field is a boolean or null. It is true for the default-workspace membership that every service account has when no explicit membership exists. Such a membership has the role `workspace_user` and cannot be removed, so the sample's pairing of `true` with `"workspace_admin"` illustrates the fields rather than a real implicit membership.

A failed call needs different handling. For HTTP 403, read `error.details.error_code` in the response body, where this endpoint can report `sandbox_egress_restricted`. The general HTTP errors of the Claude API can occur here as well.